**Config objects for the computer toolset's mouse actions**

`BetaComputerLeftMouseDownConfig`, `BetaComputerLeftMouseUpConfig`, `BetaComputerMiddleClickConfig`, `BetaComputerMouseMoveConfig` and `BetaComputerRightClickConfig` are objects in the Claude API's beta Messages reference. Each holds the config overrides for a single mouse action in the computer toolset. In the same order, they apply to `left_mouse_down`, `left_mouse_up`, `middle_click`, `mouse_move` and `right_click`. The name of every object follows the name of its action.

```
BetaComputerLeftMouseDownConfig  -> left_mouse_down
BetaComputerLeftMouseUpConfig    -> left_mouse_up
BetaComputerMiddleClickConfig    -> middle_click
BetaComputerMouseMoveConfig      -> mouse_move
BetaComputerRightClickConfig     -> right_click
```